Enterprise Frontier Safeguards (EFS), currently in beta, is Zero Data Retention (ZDR) for eligible organizations that use Claude's most capable models. Under EFS, Anthropic doesn't retain the organization's prompts and responses, and Sealed Safety Data is written to storage that the customer owns. The offering has two parts that come together: customer-owned storage, and review of Safety Cases by people who work at the customer's organization.